**Quick one: how do I hide the browser toolset's `type` member? It clashes with the entry's own `type` field.**

There's no clash, because the two sit at different levels. In a Claude Messages API request, the outer `type` identifies the toolset entry in `tools`, while a `type` key inside `configs` refers to the member of that name:

```json
{
  "type": "browser_toolset_20260801",
  "configs": {"type": {"enabled": false}}
}
```

With `enabled` set to false, the `type` member is removed from the schema served to the model. Nothing else needs listing. `configs` holds sparse overrides keyed by member name, so every member without a key there keeps its default settings.